# Code review: extracting company records with a Claude API Message Batch

A teammate submitted this excerpt of a `params` object for a request to `POST /v1/messages/batches`. The job pulls a company name out of each document as JSON.

```json
{
  "max_tokens": 1024,
  "thinking": {"type": "enabled", "budget_tokens": 512},
  "tools": [
    {
      "name": "record_company",
      "input_schema": {
        "type": "object",
        "properties": {"company": {"type": "string"}},
        "required": ["company"]
      }
    }
  ]
}
```

**Approach: approved.** Defining a tool is a valid way to get structured data. Tools in the Claude API serve workflows that run client-side functions, and they also apply whenever you want the model to produce a particular JSON structure. Here `input_schema` is the JSON schema for the `input` that will appear in the model's `tool_use` blocks.

**`budget_tokens`: must change.** The type `"enabled"` selects manual extended thinking, which needs a `budget_tokens` of at least 1,024. A value of 512 is below that minimum.

**`max_tokens`: please raise.** Thinking tokens count toward `max_tokens`, so thinking and the `tool_use` output draw on the same limit. A cap of 1,024 beside a budget of 1,024 sets aside nothing for the output.

**`description`: please add.** The field is optional in a tool definition, but it is strongly recommended.

**Model support: please confirm.** Which `thinking` types are accepted depends on the model, as does the behavior when `thinking` is left out. If the chosen model accepts it, `{"type": "adaptive"}` lets Claude decide when and how much to think.

Suggested revision, for a model that accepts `"enabled"`:

```json
{
  "max_tokens": 4096,
  "thinking": {"type": "enabled", "budget_tokens": 1024},
  "tools": [
    {
      "name": "record_company",
      "description": "Record the name of the company discussed in the document.",
      "input_schema": {
        "type": "object",
        "properties": {"company": {"type": "string"}},
        "required": ["company"]
      }
    }
  ]
}
```